About 40% of all disease genetic factors have had their specific mechanisms of action identified at the level of individual cells, by the account of the researcher whose team analysed the data. Marketed treatments address some of these mechanisms, he said, while the vast majority have none. The claim comes from Professor Joseph Powell, whose group at the Garvan Institute of Medical Research in Australia generated genomic information on individual cells, and he made it in an interview with Anthropic.